A smaller model and a lower effort level are two levers that can cut latency in a Claude application. Either might also score lower on the project's eval. Before one is applied, its score and its time should be set beside those of the current setup. Under the "Allow a quality drop" option of `/claude-api latency-optimize`, such changes are kept and reported this way, and the user picks what to apply.